Three help desk tickets reach Mei on the same morning, each asking why something in Claude Code or Cowork is missing. Her company is on Claude Enterprise with the HIPAA configuration applied, the setting that places local-mode sessions under Anthropic's Business Associate Agreement. She can sort the tickets by the feature's availability value, of which there are three.

- **Available:** members can use it with no action from an Owner. A feature inside Cowork or the Code tab of Claude Desktop appears only once an Owner has turned on Cowork or the Code tab.
- **Off until an Owner turns it on:** disabled by default, and an Owner can enable it in **Organization settings**.
- **Not available:** off, with no setting that enables it.

Mei forwards second-category tickets to an Owner. For the third category she closes the ticket, since no switch exists.